Endpoints of the Claude Enterprise Analytics API are documented at https://platform.claude.com/docs/en/api/beta/organization/analytics. They return engagement, adoption and cost data for a Claude Enterprise organization across Claude products, including chat, projects and Claude Code. Coverage includes user activity, active-user summaries, project, skill and connector usage, and cost and usage reports. Calls need an Analytics API key, which is an Enterprise Admin API key with the `read:analytics` scope that the primary owner creates in claude.ai. Claude Code activity that runs through Amazon Bedrock is not returned.